Drafting, summarizing, monitoring and preparing go to agents powered by Claude in Slack, while reviewing, deciding and redirecting stay with a person. Results travel from the agents to the human, and the work then returns to the agents for its next step. Anthropic's article "Turning conversation into knowledge: how Slack builds human-agent teams" describes this cycle of handoffs as the core rhythm of a human-agent team.